After an attestation is cleared or reaches its end date on the claude.ai Security posture page, the control still has a result, and the kind of control decides which one. Where Anthropic can compare the setting with its recommended value, the outcome of that check becomes the result; this is an automatic control. Where only a person can decide, for example because the setting lives in another vendor's console, the control is manual and shows Not attested (`not_attested`).